**`include_inherited=true` on Get Slack Workspace**

Setting `include_inherited=true` on the beta Claude API endpoint Get Slack Workspace changes what the response describes:

```
GET /v1/organizations/claude_tag/slack_workspaces/{id}?include_inherited=true
```

The `settings` object then holds the Claude Tag settings that apply in the Slack workspace once the organization's Slack defaults are taken into account, and every member of the `sources` object names the settings level its value comes from. If a settings level cannot be read, the request fails with HTTP 503 and does not resolve values against that level.